**Q: Does skill-creator's benchmark analyzer compare the evals with each other, or only look at individual checks?**

It does both. After going through each expectation, the analyzer agent in the skill-creator plugin has a separate cross-eval step that looks for patterns across evals. It asks three questions there. Are certain eval types consistently harder or easier? Do some evals show high variance while others are stable? Are there surprising results that contradict expectations? A sample note from its instructions shows what a variance finding can look like: "Eval 3 shows high variance (50% ± 40%) - run 2 had an unusual failure that may be flaky".